**Former repository names in Update Bundle Repositories**

Update Bundle Repositories, in the beta Claude Tag API for Claude Enterprise organizations, normally refuses an outdated GitHub name. When another repository or GitHub organization has taken that name and you're allowed to add it, five cases pass:

* The request also includes the renamed repository's current name.
* The list holding the repository changed after the rename, so the Bundle stores the new name.
* Two renames happened with no stored-name update between them, and you send the middle name.
* The repository was deleted or transferred.
* The entry is `owner/*`, and another connected GitHub organization took the name.